**Q: Linear, non-linear, focused, two-loops. How do I choose for my AI Fluency class?**

Match the approach to three things: your students' readiness, the time available and the learning goals. That is the guidance in Claude Academy's course on teaching the AI Fluency Framework. On readiness, beginners who need structure do best with the linear approach, which steps from Delegation through Description and Discernment to Diligence. More experienced students benefit from the non-linear approach (moving flexibly between competencies) or the two-loops approach (nested strategic and tactical processes), both of which reflect real-world complexity, or from the focused approach, which gives greater depth in a single competency. Weigh your time and goals together with readiness before deciding.